**Q: Does an MCP server entry look the same in a plugin's .mcp.json as in plugin.json?**

The entry is the same kind of object, but it sits at a different level. In the examples from the mcp-integration skill (part of Anthropic's plugin-dev toolkit for Claude Code), `.mcp.json` uses Model Context Protocol (MCP) server names as top-level keys, each holding settings such as `command`, `args` and `env`:

```json
{
  "database-tools": {
    "command": "${CLAUDE_PLUGIN_ROOT}/servers/db-server",
    "args": ["--config", "${CLAUDE_PLUGIN_ROOT}/config.json"],
    "env": {
      "DB_URL": "${DB_URL}"
    }
  }
}
```

In `plugin.json`, the server is nested under `mcpServers`, next to the plugin's `name` and `version`:

```json
{
  "name": "my-plugin",
  "version": "1.0.0",
  "mcpServers": {
    "plugin-api": {
      "command": "${CLAUDE_PLUGIN_ROOT}/servers/api-server",
      "args": ["--port", "8080"]
    }
  }
}
```